Some organizations want Claude in Slack as one identity shared across the organization, with admins setting the access that it has. Claude Tag is built that way. The `@Claude` that it runs in a team's channels is the organization's shared identity, operating with admin-configured access. Teams on a Team or Enterprise plan can get this through the Claude Tag Slack integration.